`trigger` is an object with two fields, `type` and `value`, placed inside a `compact_20260112` edit. It tells threshold compaction, the beta automatic summarization feature of the Claude Messages API (header `compact-2026-01-12`), at what point to act. For `type`, the API supports `input_tokens` and nothing else. For `value`, the floor is 50,000 tokens. An edit that leaves `trigger` out behaves as if it contained `{"type": "input_tokens", "value": 150000}`. This edit lowers the threshold to 80,000 input tokens:

```json
{"type": "compact_20260112", "trigger": {"type": "input_tokens", "value": 80000}}
```